**`@modelcontextprotocol/server` 2.x and Python `mcp` 2.x**

`@modelcontextprotocol/server` 2.x and the Python `mcp` 2.x package are the SDKs to use when building a remote Model Context Protocol (MCP) server with elicitation for Claude. Elicitation lets the server ask the person for input through a form or a link during a tool call, and in Claude it calls for specification version 2026-07-28. The older `@modelcontextprotocol/sdk` 1.x isn't suitable, because it stops at specification version 2025-11-25.